**Consistent vendor scoring across procurement, security and legal**

When several groups review vendors, approvers benefit from memos that look alike and apply the same criteria, whoever produced them. In Claude Cowork, the criteria can be packaged once: the risk tiers, the controls that count as deal-breakers, and the format of the memo. They live in a custom vendor review skill, for example `/vendor-risk`, and the way to align procurement, security and legal is to share that skill with them.